# Code review: an inline command hides an existing one

**Context.** The Claude Code plugin `my-plugin` has a command, a Markdown file the user runs by name, at `commands/db/migrate.md`. A pull request edits the manifest, `.claude-plugin/plugin.json`, to read:

```json
{
  "name": "my-plugin",
  "commands": {
    "about": {
      "content": "Summarize what this repository does in three sentences.",
      "description": "Summarize the repository"
    }
  }
}
```

**What is correct.** The entry is valid. It defines `/my-plugin:about` inline, with no Markdown file behind it, and running `/my-plugin:about` in a session after loading the plugin confirms that it loaded.

**Blocking issue.** Once the `commands` key is set, Claude Code reads it instead of scanning `commands/`. Until this change, the scan found `commands/db/migrate.md` and exposed it as `/my-plugin:db:migrate`, since a subdirectory adds a segment to the name. The new manifest doesn't list that file, so the scan that supplied the command is gone. The author may have had the `skills` key in mind: directories listed there are added to the default `skills/` scan. The `commands` and `agents` keys behave differently and replace the scans of `commands/` and `agents/`.

**Suggested fixes.**

- Remove the key and save the text as `commands/about.md`. A file at `commands/<file>.md` becomes `/<plugin>:<file>`, so the name is still `/my-plugin:about`, and the file accepts the same frontmatter as a skill.
- Keep the key and list the migration command in it as well. The key accepts a path, an array of paths, or an object in which each command name maps to a `source` file or to inline `content`.

The key is only needed for command files kept outside `commands/` or for a short command defined without a file.